**What does `allow_mcp_servers` do, and would it clear the 400 I get when starting sessions in a `limited` environment?**

It can, if the error comes from the MCP host check. With a `limited` environment in Claude Managed Agents (beta), session creation fails with a 400 error when a declared MCP server has a host that isn't in `allowed_hosts`. The check covers the agent that the session runs, plus every agent listed in `subagents.predefined_agents` or `workflows.predefined_agents`. A subagent that declares `https://api.githubcopilot.com/mcp/` triggers it even when the lead agent declares no servers.

You have two ways forward. Put the missing host in `allowed_hosts` to pass the check, or set `allow_mcp_servers` to `true` in the environment's networking, which turns the check off.